The conflicts check in `/matter-intake`, a skill of the litigation-legal plugin in Anthropic's claude-for-legal repository, records a status of `cleared | pending | not-run | waived` and a method of `corporate-legal | outside-counsel | system-check | informal | other`, matching what the practice profile (`CLAUDE.md`) declares. It also captures who cleared it, the cleared date as YYYY-MM-DD, and notes on anything flagged but cleared. The names and entities checked against are listed too: counterparty, known affiliates, adverse counsel if known, and key witnesses. That list may be thin, but "no" is not accepted.